**Questions from a first run of `drop_block_probe.py`**

`drop_block_probe.py` is a script in Anthropic's `/claude-api preserved-thinking-migration` workflow. It replays captured conversations against the Claude Messages API with the `thinking-binding-controls-2026-08-01` beta header. Preserved thinking, on models such as Claude Fable 5.2 and Claude Haiku 5.5, binds each `thinking` block's signature to the conversation before it, and the probe shows which replayed blocks fail that prefix check.

*Why is my run inconclusive?* The response's `input_transformations` array probably held a `thinking_mismatch_allowed` entry. That type marks a block that failed the prefix check on a request that got no error, so the model received it unchanged and it was billed. Claude Fable 5.1 with `thinking.block_binding.prefix_mismatch_behavior` unset is one case that can produce it, with an entry for each block after the edit. A request that sets the field never gets one, and the probe sets it on every request. It therefore concludes that the field was stripped en route and treats the turn as not evaluated.

*What does `WARN` mean?* An entry carried a reason other than `prefix_binding_mismatch`, `model_binding_mismatch` or `organization_binding_mismatch`. Later checks add values, so your own parser should skip unfamiliar types and reasons.

*Where does the "why:" line come from?* It prints two fields of the `anthropic-thinking-prefix-mismatch` response header: `pattern`, the shape of the edit, and `changed_validated`, the first changed path in the request. Both are hints. The header is unpublished and may change or stop without notice, and in `--stream` mode the line may be missing.

*What do I rely on when the line is missing?* Run the companion script `prefix_diff.py` over consecutive requests. It reads only what your harness sent, which makes it the primary detector whatever shape the response takes, and it describes edits in the same words as `pattern`.